Scheduled link checks are one way for an app on Linked billing (Claude Platform OAuth, beta) to notice unlinks, which Anthropic doesn't report to you. A scheduled check covers every customer and keeps your product's view of who's linked up to date. The interval is a trade-off that you choose: running checks more often shows an unlink sooner, and it takes more requests to do so.